A spreadsheet-auditing tool sized its output limit to fit a two-paragraph verdict. Easy files work, but on tangled workbooks the reply from Claude is cut off or never reaches the verdict.

In the Claude Messages API, thinking, the reasoning Claude does ahead of its answer, counts toward `max_tokens`. Long thinking can consume the entire limit before the answer begins.

There are two fixes. The developer can raise the limit so that reasoning and answer both fit, for example `max_tokens=16000` in Python. Or the developer can lower effort, the setting for how readily and how deeply Claude thinks.

The field's name depends on the SDK language:

| Language | Name |
|---|---|
| Python | `max_tokens` |
| PHP | `maxTokens` |
| Java | `.maxTokens()` |
| C# | `MaxTokens` |
| Go | `MaxTokens` |